**From permission check to finished custom tool**

Before executing anything, a client asks whether the call is allowed. If a confirmation is required, `user.tool_confirmation` goes out ahead of the result, since the reverse order ends in a 400 error. Once the tool is running, the client doesn't stop consuming stream events, and it reports the outcome in `user.custom_tool_result` at completion. This is the handling for an `agent.custom_tool_use` event in a Claude Managed Agents (beta) session with async tools, the setting that frees the agent to work while its calls are open.